Decisions about where to reallocate budget, which content performs best, and which channels to double down on are informed by one system across Zapier's whole influencer program, according to Senior Manager of Influencer Marketing Matt Brown. He characterized the change as a move away from retrospective reporting toward forward-looking guidance. "What started as a reporting gap is now the system guiding our investment decisions across the entire influencer program," he said of the dashboard he developed with Claude Cowork.